Someone who moves between several AI assistants may want one memory that travels with them from each assistant to the next. A plugin in the Claude marketplace on claude.com is presented as serving that purpose, under the tagline "portable memory you own, across your AI assistants." The memory itself is called Configure, and the plugin's name is Configure Memory.